**Q: Does self-hosted Claude Managed Agents put `metadata.user_id` on every model call, whichever provider I pick?**

The destination decides. `metadata.user_id` is a request body field that holds the label `cma-server` unless you set your own identifier.

The server includes it on calls to:
* the Claude API
* Microsoft Foundry
* a model gateway accepting the same requests as the Claude API

It never includes it on calls to:
* Amazon Bedrock
* Claude Models on Google Cloud (Google managed)
* a model gateway that takes a different request format

For gateways, then, the request format is the thing to check: a gateway that accepts Claude API requests will receive the field.